The label "from this run's exports, not stored history" signals a fallback run in Anthropic's Claude for Manufacturing plugin: stored records could not be read, so the trend was built from exports that cover earlier days. Where exports do not reach back, the page states that the trend is unavailable because the dashboard could not be read. A separate case, no stored history and nothing to back-fill, produces no empty chart, only the message "First run: no stored history yet. The trend starts with tomorrow's run." All three outcomes belong to the morning-plant-pulse skill's Trend panel.